While tracing a failed call, site reliability engineer Tomás sees that a Claude Code session attaches an identifying header to its outbound request, yet the header never appears in the logs of the inventory service that receives it. He suspects a bug.

The behavior is intended in the self-hosted Agent Proxy. A session sends the proxy a credential that Anthropic issued to it, in the `Proxy-Authorization` header. The proxy removes that header. It then sends the credential to Anthropic in a separate field of each check, the description of a request that goes to Anthropic before the request is forwarded. When the session's credential works only through the proxy, which is the default for runner and session tokens, that field carries the Anthropic token that the proxy keeps for the credential instead. An Anthropic token is one the Anthropic API accepts directly.